**What Needs certificate means on an MCP tunnel**

**Needs certificate** is the badge shown next to a tunnel's name in the Claude Console until a CA is registered for it. For MCP tunnels on Claude Platform (research preview), register one manually from the tunnel detail page: scroll to **Certificates** and click **Add certificate**. **Choose file** accepts `.pem`, `.crt` and `.cer` files. Pasting also works, using the text printed by:

```bash
cat data/ca.crt
```